A platform engineer browsing Anthropic's GitHub repository anthropics/oncall-kit, the On-Call Kit, opened `test-fixtures/corpus/threads/INC-2043.md` and wondered whether she was reading about a real outage that she could cite in a team talk. She was not. The file's heading reads "INC-2043 — 2026-05-11 (FICTIONAL — test fixture)", so its people, dates and details are made up.

The file is a short invented incident thread. A bot named alerts-bot reports `artifact-store-errors` firing. A fictional responder, Priya Shah, picks it up and notes that it "didn't match our usual patterns." She gives the root cause as "artifact store cleanup job deleted fresh cache entries" and the fix as "fixed retention rule." At +33m she writes that metrics are back to baseline and resolves the incident. The engineer could present the thread as an example of that alert-to-resolution sequence, provided she labeled it fictional.